A colleague tells Lena, a mobile developer, that a new version of their lint plugin is out and that the team catalog has gained two more plugins. She wants Claude Code's copy of the catalog to pick them up.

She needs `claude plugin marketplace update [name] [options]`, run from the shell. It refreshes a marketplace, which is a source you install plugins from, fetching new plugins and versions. Naming a marketplace refreshes only that one:

```bash
claude plugin marketplace update your-marketplace
```

Claude Code reports `Successfully updated marketplace: your-marketplace`. Omitting the name refreshes every marketplace:

```bash
claude plugin marketplace update
```

In that case the output is a count, such as `Successfully updated 2 marketplaces`. In a terminal the success line drops the word `Successfully`; when stdout or stderr isn't a terminal, the word stays.